Sellers who use Printify or print on demand and want better listing text can have an Etsy title, a description and 13 tags written for a Printify product, then placed back on that product in Printify. The skill responsible is printify-listing, from the Create Listing for Etsy plugin in the Claude marketplace.